# Decision Guide: Matching a Symptom to a Cause in a Zoom Video SDK Android App

The Zoom plugin in Anthropic's `anthropics/knowledge-work-plugins` repository, a partner-built Claude plugin, includes a preflight runbook for Video SDK on Android. Its fast decision tree covers three symptoms.

| Symptom | Cause the runbook points to |
|---|---|
| Join fails immediately | Invalid or expired token, or a session field mismatch |
| Media state is stuck | Listener binding/order issue, or a permission/device problem |
| Behavior is inconsistent after an update | Wrapper/native SDK version mismatch |

**First, make sure the tree applies.** The runbook covers a Video SDK custom session flow for Android, and its first check is to confirm that the integration is exactly that and not Meeting SDK. The UI and state should follow session events, not meeting semantics.

**If the join fails at once,** compare the app against the runbook's credential requirements. The session JWT token is generated by the backend, and the Video SDK app credentials (SDK Key and Secret) are stored server-side. The values of `sessionName`, `userName` and role type must be resolved before the join takes place.

**If media state does not move,** there are two places to look. One is how and in what order listeners were bound. The other is permissions and devices.

**If trouble began after an update,** compare the wrapper version with the native SDK version. Wrapper platforms carry an added requirement in the runbook, namely JS/native bridge synchronization checks. The runbook also warns that Zoom SDK and API names can drift by version, and it advises validating current names against the docs or raw docs before release.